**Q: I've added the Zoom Video SDK package to my Flutter project. As I understand it, I create a `ZoomVideoSdk` object and then call an init method with a config. Is that right?**

Yes, that is the sequence. The Zoom plugin, a partner-built Claude plugin in Anthropic's knowledge-work-plugins GitHub repository, shows it in the Flutter setup guide of its Video SDK skill. You construct the SDK object, then await `initSdk` with an `InitConfig`:

```dart
final zoom = ZoomVideoSdk();
await zoom.initSdk(InitConfig(
  domain: 'zoom.us',
  enableLog: true,
));
```

The guide's config sets two fields: `domain` is `'zoom.us'` and `enableLog` is `true`. This step follows installing the `flutter_zoom_videosdk` package with `flutter pub get`.